Halfway through writing a resend script, an engineer at an aquarium-care app gets stuck. She has the declined results from a bulk run on the Claude API and is hunting through them for the questions that were asked. They aren't there.

Results from Claude Message Batches, which run many Messages API requests asynchronously, don't include the original request. What each entry does carry is the `custom_id` of its request, so the app keeps its own mapping from ID to prompt and looks the text up there. In the Python SDK, with `client` as an `anthropic.Anthropic()` instance and `batch_id` naming an ended batch:

```python
prompts = {
    "tank-1": "How often should a filter be cleaned?",
    "tank-2": "Which medications are unsafe for snails?",
}

for entry in client.messages.batches.results(batch_id):
    result = entry.result
    if result.type == "succeeded" and result.message.stop_reason == "refusal":
        print(prompts[entry.custom_id])
```

The recovered prompt becomes the content of the retry sent to another model.